**Why a self-published channel still needs the development flag**

You can package a Claude Code channel as a plugin, publish it to your own marketplace, and find that it still requires `--dangerously-load-development-channels` to run. The reason is the approved allowlist, which your marketplace's channel isn't on. Unless an admin has substituted the organization's `allowedChannelPlugins` list, the approved set is the channel plugins in `claude-plugins-official`. A channel is an MCP server that sends outside events into a session. The feature is in research preview, with explicit enablement needed for Team and Enterprise organizations.